A plugin's shares within the organization API are read from GET /v1/organizations/plugins/{plugin_id}/shares. Go code built on the Anthropic Go SDK gets them from the `Shares` sub-resource of `Plugins`, by calling `client.Organization.Plugins.Shares.List` with the plugin's ID and an `anthropic.OrganizationPluginShareListParams` value. Each entry has the type `anthropic.PluginShare`, and the entries are delivered in a `*pagination.PageCursor`.

```go
var query anthropic.OrganizationPluginShareListParams
shares, err := client.Organization.Plugins.Shares.List(ctx, pluginID, query)
```